**The `port` option and `RIVET_PORT`**

`port` is the `TeamChatClient` option that sets where the Rivet server listens in the Zoom plugin's getting-started pattern, found in Anthropic's knowledge-work-plugins repository. `TeamChatClient` is Rivet's client for Zoom Team Chat. The example reads the environment variable `RIVET_PORT`, falls back to 8080 when it is not set, and converts the result with `Number(...)`.

```javascript
port: Number(process.env.RIVET_PORT || 8080),
```